A financial report may list its risks under "Risk Factors" and describe how the company intends to deal with them under "Strategy Outlook". If an application gives Claude only the first of these sections, important context from the second is missed. Incomplete context of this kind is a pitfall of Retrieval Augmented Generation (RAG), in which only the chunks judged relevant are placed in the prompt.